Packaging the house formatting rules for a grain cooperative's harvest reports, a developer reaches for reusable instruction bundles on the Claude API. The cooperative has legacy zero data retention (Legacy ZDR), and she assumes anything outside it would fail with an error.

Agent Skills (`/v1/skills`, or `/v1/messages` with `skills`) is marked "No" for ZDR and for HIPAA in Anthropic's feature eligibility tables. "No" means not eligible, and it doesn't promise enforcement. Unless the Details column says otherwise, the API can't be relied on to block such a feature under HIPAA readiness, Legacy ZDR or Enterprise Frontier Safeguards ZDR (EFS ZDR, in beta).

Under either ZDR arrangement, data the feature handles falls outside the arrangement and follows the feature's documented retention policy, which for skill data is the standard policy. Batch processing shows a Details exception: under EFS ZDR, the Batch API refuses new batches for some organizations.